Before a large send, a revenue operations analyst wants to see how many people match her criteria and why each one qualifies. The Common Room plugin's contact-actions skill builds this into every filter run as a preview. Claude runs `commonroom_list_objects` with the final filter and `"recordCount"` in properties to get the total. It then shows the count, a plain-language summary of the filter, the exclusions applied, and 5–10 sample rows, each with the signal that qualified that contact. The count decides what comes next. If more than 1,000 contacts match, the audience has to be narrowed, because the action would refuse the run. If fewer than 5 match, Claude offers to widen it. A match of 1,400 contacts, for instance, would send her back to tighten the filter.